Source attribution in the `termination-review` skill (Anthropic's employment-legal plugin) requires a tag on every citation in the termination plan. Citations retrieved from a legal research connector carry `[Westlaw]`, `[CourtListener]` or the MCP tool name. Web-search citations carry `[web search — verify]`, citations recalled from training data carry `[model knowledge — verify]`, and citations the user supplied carry `[user provided]`. The skill says that citations tagged `verify` have higher fabrication risk and should be checked first, and it tells Claude never to strip or collapse the tags.